A coordinator at a vocational school runs many instructor-led sessions from Macs. Instructors and assistants need different powers, classes split into small groups, and she does not want an update pushed to every machine before anyone has checked it. Among its macOS Meeting SDK scenarios, the Zoom plugin (a partner-built Claude plugin in the GitHub repository anthropics/knowledge-work-plugins) covers this case as Scenario 3, "Training operations console."

Such a console hosts meetings with role-aware controls, so the available controls take account of a person's role. It uses breakout and participant controllers, which fit her need to manage small groups and attendees. Her concern about updates is met by the third point: the console adds upgrade compatibility checks before broad deployment, so the checking comes ahead of the wide rollout.